Three kinds of credential select a Messages API request's workspace in three different places on Claude Platform. A wrong choice can let a call succeed with no Enterprise Frontier Safeguards (EFS) applied.

| Credential | Where the workspace is set |
| --- | --- |
| Developer API key for one workspace | The key's scope |
| Federation token, with a federation rule covering more than one workspace | `workspace_id` in the federation token exchange |
| Credential for more than one workspace | The `anthropic-workspace-id` header |